After raising the interpreter version in `pyproject.toml`, the maintainer of a community-garden plot allocator considers the job finished. A teammate suspects that older settings remain elsewhere. The allocator uses Claude through the `anthropic` Python SDK and is headed for 1.x.

Version 1.x requires Python 3.10 or later, and a Python 3.9 floor (the oldest version a project declares or tests) can sit outside the dependency manifests. It may be in CI config, `tox.ini`, `noxfile.py`, `.python-version` or a `Dockerfile`.

```bash
rg -n -F -e "requires-python" -e "python_requires" -e "python-version" \
         -e "py39" -e "3.9" \
         pyproject.toml tox.ini noxfile.py .python-version Dockerfile
```

The CI config files get the same search. Dropping 3.9 is the project owner's decision, proposed as its own change and never made silently. On Python 3.9, `pip` keeps resolving the last 0.x release, so nothing breaks until the project moves.